MCP, the Model Context Protocol, is an open-source standard, which means one MCP server can be used by any app that supports MCP. An MCP server gives Claude tools and performs the requested action through the system's API. A server for a company's meeting rooms, for instance, would offer Claude a `book_room` tool and make the reservation by way of the room booking API.